`quickdesign auth login` is the command that authenticates a user with the QuickDesign CLI, the command-line tool for generating AI images and videos through QuickDesign's hosted models. It starts a browser flow, and it needs to be done only once. The QuickDesign CLI skill for Claude lists it first among its quick-start commands.

```bash
# Auth (one-time, browser flow)
quickdesign auth login
```